Harborline makes a berth-planning assistant for marinas, and its developer has typed "Claude for Marinas (Official)" into the name field while registering the product in the Claude Console. Marinas will pay for their own usage with Linked billing, in beta on the Claude API.

That name starts with a word that isn't allowed there. An app name can't begin with "Claude" or "Anthropic", and it can't begin with a look-alike of either, so a respelling doesn't help. The word "official" can't sit next to either name, which rules out "Harborline, Official Claude" as well.

Customers read the name at the moment they approve the app, so it should open with the product's own name. "Example Analytics for Claude" shows the pattern. Following it, the developer enters "Harborline for Claude", which a marina manager will recognize as the product she already uses.